**Connecting Claude's context folder to a cloud provider**

A connected third-party cloud drive is one possible home for the folder of files that Claude references for context, alongside a Claude project and a folder on the user's computer. A user who prefers the cloud option can ask Claude for a step-by-step guide on connecting to the third-party cloud provider. The request fits into the same conversation in which Claude sets up the folders that track the user's work.